`retrieve` on `client.beta.memory_stores.memories` defaults to `view="full"`, so the text of the memory arrives without any extra argument. It reads a single memory by ID from a Claude Managed Agents memory store (public beta), in which a memory is one text file. With the Python SDK:

```python
mem = client.beta.memory_stores.memories.retrieve(memory_id, memory_store_id=store.id)
print(mem.content)
```

The `view` parameter matters mainly on list endpoints. `memories.list`, for instance, defaults to `"basic"` and returns metadata only.